**Q: Everything on our side of Anthropic's portal is finished. Is there anything our vendor still has to do?**

Yes, whichever outcome you're after. For the data retention exemption, under which models that require data retention run under the vendor's Legacy zero data retention, tell the vendor you're approved. It applies only once the vendor moves your requests, so ask when that's done.

For Enterprise Frontier Safeguards (EFS, in beta), after you confirm the program requirements and accept the terms in the Verification Portal, ask the vendor how to set up your bucket and key. The vendor connects them and turns on EFS in its product. Your requests get EFS only if the vendor supports it.